Let the Claude Messages API tell you when a server-held conversation can't be extended, instead of counting minutes in your client. Always attempt the follow-up turn. Should it be rejected, rebuild by sending every message, the newest ones included, together with `system` and `tools`, in a request marked `"thread": {"type": "create"}`. Use the `id` from that response as `previous_message_id` on the following turn. In the message threads beta (header `message-threads-2026-08-12`), the signal that triggers this replay is a 404 error whose code is `thread_not_found`.